An internal developer portal at an airline needs a panel showing which repositories a team's Slack setup lets Claude edit and which it lets Claude only view. The portal's author expects to make a separate call for each kind.

One request to the Claude Tag API (beta, Claude Enterprise organizations only) returns both. It reads a Claude Tag Bundle, which gives Claude access to GitHub repositories wherever it is attached in Slack. With the Python SDK, pass the Bundle's ID:

```python
client = anthropic.Anthropic()

result = client.beta.organization.claude_tag.bundles.repositories.retrieve(
    "capp_011CZkZjLP1cWxj5EtMmdgbq"
)
```

The JSON response looks like this:

```json
{
  "type": "bundle_repositories",
  "bundle_id": "capp_011CZkZjLP1cWxj5EtMmdgbq",
  "repositories": ["acme-labs/*", "acme/api"],
  "read_only_repositories": ["acme/docs"]
}
```

The panel fills its "can edit" column from `repositories`, the write access list, and its "view only" column from `read_only_repositories`. The call needs an Enterprise Admin API key with the `read:claude_tag` scope.